**Q: People will connect to my remote MCP server from both claude.ai and Claude Code. Can I register one OAuth redirect URI and be done?**

No. The redirect URI, which is the address your authorization server sends a user back to after sign-in, depends on the Claude surface the user connects from. The hosted Claude apps (claude.ai on the web, Claude Desktop, Claude mobile, and Cowork) share one fixed callback URL:

```text
https://claude.ai/api/mcp/auth_callback
```

Claude Code works differently. It's a native client and uses a loopback redirect to the user's own machine, such as `http://localhost:3118/callback`, on a port that changes from session to session. Your authorization server must accept both kinds of redirect.